**Q: Does the compliance-check skill in Anthropic's legal plugin look at any privacy laws besides GDPR and California's?**

Yes. The compliance-check skill, part of the legal plugin in Anthropic's knowledge-work-plugins repository on GitHub, covers GDPR and CCPA/CPRA in detail and then lists seven more regulations to monitor. They are LGPD (Brazil), POPIA (South Africa), PIPEDA (Canada, at the federal level), PDPA (Singapore), the Privacy Act (Australia), PIPL (China) and UK GDPR (United Kingdom). Each one appears in a table with its jurisdiction and key differentiators.

The skill says that it assists with legal workflows but does not provide legal advice. It also warns that regulatory requirements change frequently and that current requirements should always be verified with authoritative sources.